The preferred way for Anthropic's TypeScript SDK to use a Node-only module is for the user to import it and pass it in. Internal SDK code is not to import such a module itself, whether statically or dynamically. For the unavoidable case, the contributor guide `CLAUDE.md` in anthropic-sdk-typescript requires a shim named `<name>.browser.ts`, set in the `browser` field of package.json, whose exports match the module's and throw on use. The reference itself is a lazy import through `src/internal/node.ts`.